Memory stores, the Claude Managed Agents feature for agent memory that survives across sessions, are offered through the Managed Agents API on four platforms. These are the Claude API, Amazon Bedrock, Claude Platform on AWS, and Claude Models on Google Cloud (Anthropic managed). The status is beta on each of the four. Platform-specific conditions apply, including which beta header a request needs and whether self-hosted sessions can use a store.